Adobe for Claude, the Adobe plugin listed in the Claude marketplace, can adapt assets for different channels. In practice this means that it resizes and crops images for social platforms and for other formats. Once that work is complete, the user can download the finished assets and share them.